**What does it mean to put a "gateway" in front of Claude Code? Our platform team keeps bringing it up.**

In Claude Code terms, a gateway is a proxy that your organization runs, sitting between Claude Code and whichever model provider you use. Developers log in to the gateway and never hold the provider's credentials themselves. Since the gateway is what they authenticate against, your organization gets a single point that it controls for authentication, usage tracking, budgets and audit logging. You can use Anthropic's self-hosted option, Claude apps gateway, which ships inside the `claude` binary, or an LLM gateway that your organization already operates.